The 429 error described in the Claude API's schema guidance for structured outputs is relevant on every Claude model, including Claude Haiku 5.5, Claude Mythos Preview and others numbered 5.5 or lower. Apart from that error, "Schema compilation" and the order of properties in "Property ordering" concern later models alone. Both belong to the page named "Structured outputs schema rules".